List remote sessions, the Compliance API endpoint at `GET /v1/compliance/apps/sessions/remote`, returns one entry for each remote session (a Cowork session running in an Anthropic-managed cloud environment). Those entries hold session metadata only, such as the session's `id`, `created_at` and `organization_uuid`. The transcript is not part of the list response; it is retrieved from the messages endpoint instead.